**One extra pass does not pick a winner**

Say `high` solves one more task than `medium` in a single pass over an eval on the Claude API, and mean cost differs by only cents. Neither difference is large enough to act on, as both fall within single-run noise. Separating the two effort levels requires repeat trials at just those competing settings, and the price of running them should be stated when they are offered.